A developer who joins a Claude Console organization that already has access to self-hosted Claude Managed Agents has two steps to take: sign in to the Claude Console (https://platform.claude.com), then switch to the organization that holds the access. When none of the developer's organizations has it yet, access must be requested first, because the self-hosted offering is not open by default. The people to contact for that request are the Anthropic account team.